**I called an MCP tool and the flight data came back twice, once as an escaped string and once as a real object. Is the server buggy?**

That duplication is intended. In a Model Context Protocol (MCP) `tools/call` result, `structuredContent` holds data conforming to the tool's `outputSchema`, the JSON Schema its definition gives for output. For backwards compatibility, the result also includes the same JSON, serialized, as a text item in `content`. An excerpt from a `searchFlights` result:

```json
"content": [
  {
    "type": "text",
    "text": "{\"flights\":[{\"flightNumber\":\"EX101\",\"priceUsd\":640}]}"
  }
],
"structuredContent": {
  "flights": [{ "flightNumber": "EX101", "priceUsd": 640 }]
}
```

Both describe flight `EX101` at a `priceUsd` of 640. The `structuredContent` object is the one that matches the schema.